An agent in Claude Managed Agents (beta) has to be told what a tool run by your code is called, what it does and which input it takes. Those three things go in `name`, `description` and `input_schema`, next to a `type` of `custom`. Together they form the custom tool declaration that you add to the agent's `tools`. The example looks up an order by its ID.

```json
{
  "type": "custom",
  "name": "get_order_status",
  "description": "Look up an order in the internal fulfillment system by order ID.",
  "input_schema": {
    "type": "object",
    "properties": {
      "order_id": { "type": "string", "description": "The order ID" }
    },
    "required": ["order_id"]
  }
}
```